**Q: How many memory stores can I put on a self-hosted Managed Agents session, and is there special syntax for it?**

Up to 8 per session, and there's no special syntax. Self-hosted sessions attach memory stores exactly as cloud sessions do, through `resources` at session create:

```python
resources=[{"type": "memory_store", "memory_store_id": ..., "access": ...}]
```

Add one entry per store, filling in the store's ID and its access level (for example `"read_only"`).

Two conditions apply. The worker serving the self-hosted environment must be a Python, TypeScript or Go SDK worker, since that worker is what puts the stores in your sandbox. The feature is also not available on Claude Platform on AWS or on Claude Models on Google Cloud (Anthropic managed).